`qbo_payroll_get_company_payroll_readiness` and `qbo_payroll_get_employees` are QuickBooks payroll calls that are answered from different places and can disagree, according to Trap 7 of the QuickBooks report traps file in Anthropic's Small Business plugin. On one company in the same minute, the employee call returned `total_count: 50`, while the readiness call returned `has_employees: false` and `run_payroll_ready: false`. The file distinguishes this from a payroll source that simply returns nothing, and says the `payroll-prep` skill treats the two failures differently.